# Reference: approval-related error codes for External Storage

External Storage is how the Admin API represents a customer-owned bucket used with Enterprise Frontier Safeguards (EFS), a beta offering. Anthropic's approval of customer-owned storage may cover the whole organization or only chosen workspaces. Three codes involve an Anthropic approval.

### `grant_required`

- **Form:** HTTP 400, with this value in `error.details.error_code`.
- **Returned by:** attach, register, and activate.
- **Meaning on attach:** the workspace isn't covered by Anthropic's approval, and nothing changes.
- **Meaning on register or activate:** the message is about the organization's approval, as these steps involve no workspace.
- **Response:** begin by checking that an Organization Admin has accepted the EFS and Enterprise Data Controls terms. Then ask your Anthropic account team for approval and resend.
- **Timing:** an approval may need a short while to reach the API, so the code can still appear right after you're approved. Resend, and contact your account team if it continues.

### `authorization_check_unavailable`

- **Form:** HTTP 503, with this value in `error.details.error_code` and a `Retry-After` header.
- **Returned by:** attach, register, and activate.
- **Meaning:** Anthropic's approval couldn't be checked at that moment, and nothing changes.
- **Response:** wait as many seconds as `Retry-After` states, then send the identical request.

### `approval_required`

- **Returned by:** attach.
- **Meaning:** it concerns a different approval, the one Anthropic gives to turn off Anthropic Human Review.

### Telling them apart

The first two codes are about permission to use customer-owned storage. With `grant_required` the approval doesn't cover the request, while with `authorization_check_unavailable` the check itself was unavailable, so the same request is resent after the stated wait. `approval_required` has a similar-sounding name, but it points to Anthropic Human Review.